Copying an older admin request in an API testing tool, a developer at a laundromat payment-kiosk company changes only the URL so that it fetches the networks permitted to reach Claude. A teammate's Python version of the same read sets no special headers, so the developer assumes none are needed.

The teammate's SDK is doing part of the work. The IP allowlist Admin API is in beta, and every request to `/v1/organizations/ip_allowlist`, whether a `GET` or a `POST`, must include the `anthropic-version` header and this beta header:

```
anthropic-beta: admin-ip-allowlist-2026-10-22
```

A hand-built request has to carry both. The SDK and the `ant` CLI send the beta header for the caller, which explains why the Python call looks bare:

```python
client = anthropic.Anthropic()

allowlist = client.beta.organization.ip_allowlist.retrieve()
```

The developer adds the two headers to the saved request, and to the write request that will follow it.